**Helping Claude find your deferred MCP tools**

With tool search on, Claude Code doesn't load a Model Context Protocol (MCP) server's tool definitions at session start, so Claude needs a cue for when to look for them. A server author supplies that cue by describing what kind of tasks the tools address, which situations should prompt a search, and what main capabilities the server has. The mechanism resembles how skills work, and the place to write this description is the server instructions field.